# Design note: planning the move of Claude for M365 users behind a gateway

**Context.** Staff use Claude's Office add-ins over a direct connection to Microsoft Foundry or Vertex AI. IT intends to route that traffic through a gateway it operates, using the manifest key `azure_base_url` for Foundry or `gcp_base_url` for Vertex AI.

**Delivery.** Until the setup wizard accepts these keys, there are two options: hand-edit the generated manifest URL, or supply the key per user from a bootstrap endpoint.

**The switch depends on users.** Setting the key doesn't move people who were already connected. Their direct connection lasts until they log out and sign in again, so the rollout has to ask for a log-out and explain its effects.

**Effect on Outlook: permanent deletion.** A log-out wipes saved Claude for Outlook conversations, the writing style, and what Claude has learned about the person's writing. It affects all accounts that have used Claude on that device, and it happens even when the log-out is done in a different Office app that shares Outlook's storage. A confirmation prompt comes first; once confirmed, the data is unrecoverable.

**Effect on Excel, PowerPoint and Word: hidden history.** Conversations in these apps survive a log-out, but adding or removing a gateway in front of Foundry or Vertex AI takes them out of chat history. A different gateway URL, Foundry resource, Google Cloud project or AWS account does the same. Signing in with the earlier details brings them back.

**Retention risk.** Hidden conversations keep counting against the limit of 50 per app. As people save new ones through the gateway, the oldest are deleted.